Three phrases from a user, "send to Luminance", "bulk review" and "AI extraction", are the stated cues for one skill in the corporate-legal plugin of Anthropic's `claude-for-legal` repository. A fourth cue comes from the diligence work itself, when `diligence-issue-extraction` runs into a high-volume category. The skill intended for all four situations is `ai-tool-handoff`, which passes bulk clause extraction to a review tool like Luminance or Kira and checks the output.